# One network boundary for all Claude Code cloud sessions

Fatima, a security architect at an insurer, is looking for a single list that would restrict where every remote agent task in the company can connect. For Claude Code cloud sessions on Anthropic-hosted environments, no such list exists: there is no organization-wide allowlist. Owners can set network access on each shared environment, but developers can still create personal environments with their own settings.

The locked option in Anthropic's enterprise guide to securing coding agents, dated November 23, 2026, is self-hosted environments, which the guide describes as being in public beta. In a self-hosted environment, the organization's own network boundary limits connections, so Fatima's existing network controls become the thing that decides where sessions can go.